**Q: I'm new to the Model Context Protocol. My app needs to hear about things happening in another system upstream. Is there an official way to subscribe, or do I have to invent one?**

There is an official extension called MCP Events, and its home is the `modelcontextprotocol/ext-events` repository. It lets you subscribe to events in upstream systems and receive them in one of three ways: by polling, by push, or by webhook.

MCP Events is currently a Beta extension. At that stage you are welcome to use it for real work, though breaking changes remain possible and get documented. Whether it will become a Stable extension or be promoted into the core specification has not been stated yet. Like every MCP extension, it is off until the developer explicitly opts in.